**Can I poll our Claude Enterprise users inside the product? Who's allowed to set that up?**

Yes, with in-product surveys. Analytics shows how much your team uses Claude, and a survey tells you what people use it for, what it's worth to them and where they get stuck. Create one at Analytics > Surveys > New survey.

Primary Owners, Owners, Admins and custom roles that have Analytics view access can create surveys and see the results. One exception applies: surveys aren't available yet for organizations that use customer-managed encryption keys (CMEK). Responses aren't anonymous, since the export includes each respondent's email, and regulated data such as PHI should be kept out of them.